Local file access is one of the key capabilities of Claude Cowork, according to Anthropic's product guide. It means that Cowork reads from files on the user's machine and writes to them directly. The user does not upload anything, does not download anything, and does not copy material into a chat window in order to have Cowork work with those files.